**Provisioning a support channel that nobody has used Claude in yet**

A help desk creates a Slack channel and wants Claude to open a separate session beneath each incoming question from day one. One call to the Claude Tag API (beta, Claude Enterprise organizations only) can't do both the setup and that configuration. Claude has no prior use in the channel, which rules the mode out even when the same request performs the setup. The refusal is a `400` with the `error_code` `slack_channel_set_up_settings_refused`. In claude.ai the mode is called **Start a thread session for every top-level message**, and its API `type` is `thread`.